`has_more` in the Claude Compliance API List chats response (`GET /v1/compliance/apps/chats`) can be true on a page that holds fewer chats than the requested `limit`, and even on a page that holds none. A short or empty `data` array therefore does not mark the end of the results. Whenever `has_more` is true, the cursors `first_id` and `last_id` are set, empty pages included, so a cursor for the next request is still available.